Code changes that have not been committed can be checked in a browser ahead of opening a pull request with the Qlane plugin for Claude. Qlane is asked to plan which cases the current diff calls for, and those cases are then run against the live, running app by driving the browser. The marketplace listing for Qlane names the component that does this test-local-changes.